`workspaces` is the required argument of `anthropic_beta_telemetry_destination`, in the Anthropic Terraform provider, that says which of the organization's workspaces an OpenTelemetry destination covers. It has three optional nested attributes: `all`, `exclude` and `include`. Both `exclude` and `include` take `workspace_ids`, a set of at most 100 workspace IDs (`wrkspc_...`) whose order does not count. Without IDs, `include` covers no workspace and `exclude` covers all of them.

```terraform
resource "anthropic_beta_telemetry_destination" "example_beta_telemetry_destination" {
  endpoint_url = "https://gateway.example.com"
  workspaces   = { include = { workspace_ids = ["wrkspc_..."] } }
}
```